# Anthropic's Business Associate Agreement: scope and acceptance

Anthropic offers commercial customers a Business Associate Agreement, or BAA, that covers its HIPAA-ready services. These include use of the first-party API, Claude in Microsoft Foundry, and Claude Enterprise plans. Customers of these services are subject to certain configuration requirements as part of the BAA, and to limits on which features and integrations are available.

Buying Claude Enterprise does not by itself produce coverage. A standard Enterprise plan has none until the organization's Primary Owner takes two actions: activating HIPAA compliance in the HIPAA-ready Claude Enterprise organization settings under "Data and privacy", and accepting Anthropic's BAA. The Primary Owner can accept the agreement directly during that activation.

Once accepted, the BAA has two kinds of boundary. The first is organizational: it applies to the single organization that accepted it and to no other. The second is by feature. Claude Console and Cowork in the cloud are among the exclusions, and so are features currently in beta, such as Claude in Office, Claude Design, Claude Slides and Claude Docs.

Features that fall inside the agreement are called Eligible Services. Among Claude Enterprise features, Chat, Voice, Web Search and Research are all covered as Eligible Services. That status depends on a date, because it holds under versions of the BAA accepted after December 2, 2025. An administrator checking whether Research or Voice is covered therefore needs two pieces of information: whether this particular organization's Primary Owner activated HIPAA compliance and accepted the BAA, and whether the acceptance came after that date.